**Enumerating skills that do not use `skill://`**

An MCP server may publish an Agent Skill (a folder of workflow instructions with a `SKILL.md`) under a scheme native to its own domain, such as `github://owner/repo/skills/refunds/SKILL.md`. A host application needs no separate mechanism to find it. Under the Model Context Protocol's Skills Extension proposal SEP-2640, dated 2026-04-23 and preserved as a Final historical record, the URI scheme makes no difference to enumeration. Skills under `skill://` and skills under any other scheme are all returned by one method, `skills/list`.